**Reference sheet: the 13 tools of the Firecrawl plugin for Claude**

The Claude marketplace lists Firecrawl as a plugin for searching and extracting web data that can be added to Claude. Its listing names 13 tools, meaning the separately named functions that come with the plugin. Every name begins with `firecrawl_`, and the names can be sorted into three sets by what follows that prefix.

| Set | Count | Tool names |
|---|---|---|
| Research-paper tools | 4 | `firecrawl_research_inspect_paper`, `firecrawl_research_read_paper`, `firecrawl_research_related_papers`, `firecrawl_research_search_papers` |
| Agent tools | 3 | `firecrawl_agent`, `firecrawl_agent_status`, `firecrawl_agent_activity` |
| Remaining tools | 6 | `firecrawl_developer_search`, `firecrawl_search`, `firecrawl_find_tools`, `firecrawl_scrape`, `firecrawl_search_feedback`, `firecrawl_gov_search` |

The three counts of four, three and six add up to the full 13.

A few patterns help in recalling the list. The research-paper set holds four verbs or qualifiers applied to papers: search, inspect, read and related. The agent set consists of the bare name `firecrawl_agent` and two extensions of it, one ending in `_status` and the other in `_activity`.

The word "search" stands as its own part of five names. It appears in `firecrawl_search`, `firecrawl_developer_search`, `firecrawl_gov_search`, `firecrawl_search_feedback` and `firecrawl_research_search_papers`. Among the six remaining tools, only `firecrawl_find_tools` and `firecrawl_scrape` lack it.

In the order that the marketplace page uses, `firecrawl_developer_search` comes first, and the three agent tools close the list, with `firecrawl_agent_activity` last.